**I'm new to remote sessions in Claude Desktop. How would I know whether the server I SSH into cuts off Claude after a while?**

Look at the start of the session. On a host with an unattended time limit, a Claude Desktop SSH remote session begins with a line such as "This host stops Claude Code after 1 hour when no one is connected."

That limit is one an administrator can set on a Linux host for every SSH user, and it requires Claude Desktop 6.6395.0 or later on your device. It counts time with no Claude Desktop connection. Without the shorter limit, a remote server and its Claude Code engines on a Linux or macOS host stop after 30 days with no connection.